**The processed image as Claude's coordinate system**

The processed image is the version of an upload that Claude works on in the Claude API: the submitted image after any resize. Bounding boxes, click points and UI element positions in a response are pixel positions on that version, with (0, 0) at the top-left corner. If the upload fit the model's long-edge and visual-token limits, no resize happened and the numbers apply to it directly. If it was larger, it was downscaled first, and the numbers have to be converted back.